A founder who runs support for a scheduling app has four old tickets he answered well by hand, and he doubts that four is enough to test an agent. In Q2b, the evidence question of Anthropic's launch-your-agent interview for Claude Managed Agents, 2–5 real past cases with known-good results form a "golden set".

One case becomes the kickoff input for v0, the first version, and the rest are held back. Once the grading rubric passes on case 1, the held-back cases run as additional sessions and are compared with what he actually did.

The skill does not gate v0 on a big eval set. It treats one real case to build against plus 2–4 held back as plenty, so his four tickets suffice. The build sheet records where the cases live, which session IDs were eval runs, and the verdict per case.